Tomás leads a mobile team and keeps standing instructions for Claude Code's subagents in a file. Today he wants one extra sentence about a release freeze, so he passes the file with `--append-subagent-system-prompt-file` and adds the sentence with `--append-subagent-system-prompt` in the same `claude` command. The session never starts. Claude Code exits with code 1 and prints:

```text
Error: Cannot use both --append-subagent-system-prompt and --append-subagent-system-prompt-file. Please use only one.
```

The inline form and the file form of this flag conflict within one invocation, so Tomás has to keep one and drop the other. He can still have both his fixed instructions and the per-run sentence: he merges the release-freeze text into the prompt file before launching, then passes only `--append-subagent-system-prompt-file`.